**Q: We still want Sealed Safety Data in our S3 bucket, but we no longer need Transcripts and Safety Cases there. Is Enterprise Frontier Safeguards all or nothing?**

You can stop just those two. On the workspace's Data retention page in the Claude Console, find **Safety Case and Transcript storage** and select **Not copied to your storage**. Do this instead of switching away from the **Enterprise Frontier Safeguards** card, which would take the workspace out of EFS (in beta).

If your customer-owned bucket still receives Sealed Safety Data, stop at that point. The remaining steps for retiring a bucket don't apply, so don't delete the storage destination and don't remove Anthropic's access.